**Resuming an interrupted eval-improvement loop**

Suppose a multi-round effort to raise a Claude-powered app's pass rate stops overnight. Picking it up again requires the round number, the objective, the best result so far and the train/test split. The `/claude-api hillclimb` workflow stores these as `current_round`, `goal`, `best`, `train_ids` and `test_ids` in `_state.json`, under `.claude/hillclimb/<flow>/` by default. Raising `pass` while holding cost is written as:

```json
"goal": {"target": "pass", "direction": "higher", "hold": ["cost_usd"]},
"best": {"round": 1, "test_score": 0.70}
```

That same file also carries `reps`, `approve_each_round`, `harness_paths`, `harness_sha` and the report settings `metrics`, `perf_fields` and `prices`.